A knitwear shop's sizing assistant handles a customer's measurement chart in one function: upload the file, send the first request, then delete the file in a `finally` block. The developer assumed that once the server was holding the conversation, it had its own copy of the chart. It doesn't. The assistant uses message threads, the Claude Messages API beta (`thread` field on `POST /v1/messages`, header `message-threads-2026-08-12` on every request), and a thread holds files by reference. Later continue requests send only new messages, yet the stored conversation still points to the chart, so every file that the conversation uses has to remain available. The fix is to move deletion out of the first-turn function and run it once the chat is over. That covers replays too, since a `thread_not_found` 404 means resending the full conversation in a new create request.